**Choosing which EFS customers to re-check**

A platform deciding which customers' Enterprise Frontier Safeguards (EFS) status to read again on Claude Platform can't pick them by looking for recently updated user profiles. The status in `programs.efs` can change while the profile's update field keeps its earlier value, so filtering on it can miss customers whose status moved. The field in question is `updated_at`, which appears as `UpdatedAt` in C# and Go and as `updatedAt` in Java and PHP.